`proxy` is an option that the Anthropic Ruby SDK accepts when you build a client with `Anthropic::Client.new`. It matters because Ruby is the exception to HTTP client replacement. The Python, TypeScript, C#, Go, Java and PHP SDKs let you supply your own HTTP client (the component that sends requests) at client creation, for example through `fetch` in TypeScript. The Ruby SDK doesn't offer that replacement.